Planning a key for an integration that pulls sessions, organization users and files from the Claude Compliance API starts with noticing that these endpoints share one scope, or key permission. The same is true of chats, messages, artifacts, projects, user preferences and group members. Create a Compliance Access Key (`sk-ant-api01-...`) in claude.ai, and during creation select `read:compliance_user_data`. It has to be chosen then, because the key's scopes are fixed afterward.